**A colleague says refusal fallback is generally available on the Claude API and only beta on Google Cloud. True?**

That's mistaken. Server-side fallback, which retries a refused request on another model within the same API call, has beta status on both platforms that support it: the Claude API and Claude Models on Google Cloud (Anthropic managed). Neither one offers it as generally available.

Its beta header is `server-side-fallback-2026-07-01`. A Python SDK request supplies the header through the `betas` argument of `client.beta.messages.create`, written as `betas=["server-side-fallback-2026-07-01"]`, together with `fallbacks="default"`. Keep the date suffix exactly as shown, since it is part of the header's name.